**How to produce a read-only report of people and keys with the Admin API**

This procedure collects two lists without modifying anything: the people in a Claude Enterprise (claude.ai) organization, and the expiration dates of API keys. It relies on features announced on July 8 and July 14, 2026.

**1. Pick a credential for the people list.** User management through the Admin API entered beta for all Claude Enterprise organizations on July 14, 2026. An Admin API key with the `read:org_audit` scope could call every user-management `GET` endpoint, which covers the reads in steps 2 and 3.

**2. Read members.** Listing members and looking one up by email address took no beta header. The same held for the member and invite operations that this report avoids: changing a role, removing a member, and sending or withdrawing an invite.

**3. Read groups and custom roles.** These requests needed an extra header:

```
anthropic-beta: ce-user-management-2026-07-13
```

The header applied to managing groups and their membership as well. Custom roles could be read.

**4. Read key expirations.** From July 8, 2026, the Admin API's List API Keys response reported each key's expiration in `expires_at`. Copy that field into the report next to each key.

**5. Interpret the dates.** An expiration was chosen when a key was created on the Claude Console's API keys page (platform.claude.com/settings/keys) or Admin keys page (platform.claude.com/settings/admin-keys), as a preset, a custom duration or **Never**. Keys that already existed were unaffected. Anthropic's advance email went to the creator and applied to keys with a lifetime of at least 7 days, so flag shorter-lived keys in the report.